**Q: I read somewhere that Claude Managed Agents isn't covered by Zero Data Retention. Is that true?**

A: Yes. Claude Managed Agents, Anthropic's hosted agent harness, is not eligible for Zero Data Retention, and it is not eligible for a HIPAA BAA either. The reason given in Anthropic's launch-your-agent inventory, refreshed on 2026-09-21, is that the product is stateful by design. A session, which is one running agent instance, holds conversation history and sandbox state. What a developer can do is remove data directly: sessions and files can be deleted at any time.